To keep costs in check, a real-estate listing writer drafts short captions with `claude-haiku-4-5-20251001` and full property descriptions with `claude-opus-5-6`. Its developer wrapped each call in a hand-written stopwatch and worries that any built-in replacement would work for only one of the two.

OpenTelemetry tracing in the Anthropic SDK, called SDK tracing, is available on every Claude model, so one setup handles both. The SDK emits a span, a timed record of one operation, for each request that it sends. The application's own OpenTelemetry exporter then delivers those spans to the observability platform.

In Python, she upgrades the SDK and adds the OpenTelemetry SDK if the app lacks it:

```bash
pip install --upgrade anthropic
pip install opentelemetry-sdk
```

She registers a tracer provider before the first call. If no spans appear, she checks that `ANTHROPIC_OPEN_TELEMETRY` isn't `false`.